A campaign pause that saves USD 1,400 can also cut off roughly 12 leads a month, and an owner told only about the saving will be angry three weeks later when the leads have dried up. Anthropic's small-business plugin uses that example to explain why a saving should never be presented alone. Its ad-manager skill, in the Change Playbook, tells Claude to put the expected loss next to the saving when asking the owner to approve a change.